Too many supports on a worksheet can leave a student working through the supports when they should be reading or writing. Anthropic's `k12-lesson-differentiation` skill, included with Claude for Teachers, treats that overload as just as damaging as giving too little help. To prevent it, the skill's English language arts rules allow only one or two embedded scaffolds on any task, a limit listed under rule R4 (Below-level scaffolds) as the scaffold density cap.